**Tool Reference: The Fireflies Connector**

The Fireflies connector in the Claude marketplace lists 24 tools for working with a user's Fireflies meetings. Grouping them by purpose makes the set easier to follow.

Eight tools read or find meeting content:

- `fireflies_get_transcript`
- `fireflies_get_transcripts`
- `fireflies_get_summary`
- `fireflies_get_active_meetings`
- `fireflies_get_analytics`
- `fireflies_get_soundbites`
- `fireflies_search`
- `fireflies_fetch`

Six tools act on a meeting:

- `fireflies_share_meeting`
- `fireflies_revoke_meeting_access`
- `fireflies_move_meeting`
- `fireflies_update_meeting_privacy`
- `fireflies_update_meeting_title`
- `fireflies_create_soundbite`

Three more form a set of transcript tools:

- `fireflies_create_meeting_from_transcript`
- `fireflies_add_transcript_part`
- `fireflies_get_transcript_parts`

Another six carry names that refer to users, groups, contacts, channels and rule executions:

- `fireflies_get_user`
- `fireflies_get_usergroups`
- `fireflies_get_user_contacts`
- `fireflies_list_channels`
- `fireflies_get_channel`
- `fireflies_get_rule_executions`

The last entry is `fred_session_create`. Every other tool begins with `fireflies_`, and this is the only one with a `fred_` prefix. Fred is the Fireflies AI assistant that comes with the connector.

Several names are close enough to be confused. The singular `fireflies_get_transcript` and the plural `fireflies_get_transcripts` are separate tools, and both differ from `fireflies_get_transcript_parts`. Soundbites appear twice, once among the reading tools as `fireflies_get_soundbites` and once among the acting tools as `fireflies_create_soundbite`. Channels likewise have two entries, `fireflies_list_channels` and `fireflies_get_channel`. Not every tool is independent of the subscription, since the listing notes that some tools depend on the user's Fireflies plan.